Always-on and webhook-triggered are two ways to deploy the environment worker for Claude Managed Agents self-hosted sandboxes (beta). The worker serves the queue of a `self_hosted` environment: it claims each session, downloads the agent's skills and the session's memory stores, and runs tool calls locally. You can keep it running continuously, as the `ant` CLI quickstart does with a single worker, or you can trigger workers from webhooks. Anthropic's guide "Deploy self-hosted workers" covers choosing a deployment pattern.